An auction house retired the notes of its old cataloguing agent for good. Now a developer wants to salvage a few useful lot-description tips and throw away the rest, and she fears that the retired set is sealed shut.

The set is an archived memory store in Claude Managed Agents (public beta). A memory store is a collection of small text files, called memories, and each change to a memory leaves an immutable snapshot called a memory version. Archiving has no undo, and it blocks new session attachments, store updates, and creating or updating memories.

Reading and cleanup remain open through the API. She can read the memories to copy out the tips, delete the memories she doesn't want, redact past versions, and finally delete the whole store. The tips have to go into a different, active store, because the archived one rejects new memory writes.